The mcp-integration skill, at version 0.1.0, is one of seven skills in the plugin-dev toolkit in the anthropics/claude-plugins-official GitHub repository. It gives guidance on integrating Model Context Protocol (MCP) servers into Claude Code plugins. Its description says to use it when a user asks to "add MCP server", "integrate MCP", "configure MCP in plugin", "use .mcp.json", "set up Model Context Protocol" or "connect external service", mentions "${CLAUDE_PLUGIN_ROOT} with MCP", or discusses MCP server types (SSE, stdio, HTTP, WebSocket).